A brief incident record can be traced in five moves: an alert fires, a responder acknowledges it, the investigation steps are listed, a root cause and fix are stated, and metrics are confirmed back to baseline before the incident is resolved. The On-Call Kit (anthropics/oncall-kit), a reference implementation for putting Claude in a team's incident channel, ships invented threads of this shape as test fixtures. They live in `test-fixtures/corpus/threads/`. One example, about a `deploy-lag` alert traced to a slow migration step, describes no real outage and carries the label "FICTIONAL — test fixture". That file is `INC-2039.md`.